**Catch, print once, re-raise**

A review that hits its turn or budget limit must not carry on to a success line. The Claude Cookbook's scheduled repository reviewer (Claude Agent SDK for Python) ensures this by catching `ResultError` around the `run_review` call that performs the pass, logging a single line, and raising the exception again so the run halts. One notebook cell differs: the induced run that proves the failure path catches the error without re-raising, since triggering it is the point. The line logged by a failed review run is `REVIEW-CYCLE-INCOMPLETE`.